**Our platform team wants to run Claude Managed Agents on our own hosts, and we like to keep config and secrets together in one file per service. Will that layout work, and who do we talk to about access?**

Access to self-hosted Claude Managed Agents is something you request from your Anthropic account team.

The single-file layout won't work, because the server splits the two. Its settings come from one YAML file, and its credentials come from its environment. Credentials never go in the YAML file. The server has two sources for them: environment variables, and the identity that your cloud attaches to the host that the server runs on. Plan for a settings file with no credentials in it, and supply each credential through one of those two routes.